An IT administrator at a logistics company is asked which credential a release script needs in order to push updated plugin files to the whole organization. He also wants to know whether their account type allows it at all.

The script calls Create Plugin Version, `POST /v1/organizations/plugins/{plugin_id}/versions`, which belongs to the Plugins API. That API is available to Claude Enterprise organizations only. Claude Platform (Claude Console) organizations cannot use it, and neither can organizations with HIPAA readiness enabled.

For an eligible organization, the accepted credential is an Admin API key that carries the `write:plugins` scope. The key travels as a bearer token in the `Authorization` header, written in cURL as:

```bash
-H "Authorization: Bearer $ANTHROPIC_API_KEY"
```

The administrator therefore confirms the plan first, then stores an Admin API key with `write:plugins` in the script's `ANTHROPIC_API_KEY` variable.